**Connecting an unlisted app to Claude Tag**

An admin who can't find a tool among Claude Tag's preset services can still give Claude access to it from Slack, provided the app has an API. The presets are only the common services, not the full set Claude can connect to. The route is to open the **Add a connector** dialog, scroll to the bottom of the list, and choose the entry there. The form then asks for a **Credential type**, which has to match the service's authentication method. An Owner or someone with the **Claude Tag Admin** permission does this through the option named **Custom connector**.